A community radio station has an agent that drafts the next day's on-air weather and events script. Its developer keeps a browser tab and a phone alarm so that she remembers to launch the run each afternoon, and holidays are when she forgets.

The agent uses Claude Managed Agents on Amazon Bedrock, a beta that AWS operates, and that offering works with an AWS service made for timed starts. Amazon EventBridge Scheduler can start sessions on a schedule. A session is a run of the agent, so a daily schedule replaces the alarm.

The session's setup requirements still hold. It needs an `environment_id`, the ARN of the sandbox where its tools run, and it runs as the IAM role in the agent's `execution_identity` unless it names another role. AWS's guide to Claude Managed Agents has the integration details.